A fundamental public policy, tethered to a statute or constitutional provision, must have been violated under one employment template in Anthropic's claude-for-legal repository. Alongside that violation, the claim-chart skill lists an employer-employee relationship, a termination (constructive discharge also counts) and damages. Because states differ on this claim, the template picks one version as representative: California's *Tameny* formulation of wrongful termination in violation of public policy.